SEP-1024 is the Final Model Context Protocol (MCP) proposal, created 2025-07-22, that requires a consent dialog before an MCP client runs any command to install or configure a local server through a one-click flow. It says this control directly addresses four threats: arbitrary code execution, social engineering, supply chain attacks, and privilege escalation. The proposal also acknowledges that residual risks remain with the controls in place. It is preserved as a historical record, and later protocol changes appear only in the current MCP specification and changelog.